Anthropic-managed Skills were the prebuilt part of the Agent Skills beta that launched on October 16, 2025. A Skill is a folder of instructions, scripts, and resources that Claude loads dynamically. The prebuilt set covered working with four file types: PowerPoint (.pptx), Excel (.xlsx), Word (.docx), and PDF. As with every Skill in that release, the code execution tool had to be enabled.